**Questions and answers about the On-Call Kit and its INC-2026 test fixture**

*What is the On-Call Kit?*
It is the `anthropics/oncall-kit` repository on GitHub, the kit behind Anthropic's blog post on building a CI on-call with Claude. According to its README, Claude investigates when an alert fires and posts a first-pass diagnosis with a link behind every claim. A human decides what to do, and Claude then watches the fix land and writes down what was learned. The kit includes playbooks, templates and a guided setup that drafts playbooks from a team's own incident history. It is a reference implementation, unmaintained and closed to contributions.

*Is INC-2026 a real outage?*
No. The file `test-fixtures/corpus/threads/INC-2026.md` is an invented incident thread, and its title line labels it "FICTIONAL — test fixture". Its date of 2026-06-12 and its events should be read as test material.

*What does the made-up thread cover?*
A `runner-capacity` alert opens it, posted by alerts-bot at 22:45. A responder called Priya Shah picks it up and investigates by looking at `runner.available` by pool, the autoscaler logs, and the read-only command `kubectl get nodes | grep NotReady`. Shah also checks node image and driver versions against the last known good set.

*How does it end?*
The stated root cause is an autoscaler that was stuck again, with cloud API errors noted as the reason. A restart and an added retry make up the fix. The closing message, marked +24m, says "metrics back to baseline. resolving."

*Does Claude appear in the thread?*
Claude posts no messages in it. Apart from the opening alert, every line comes from Priya Shah.